**I was taught to move a manual cache breakpoint forward on every turn of an agent loop. Is that still the recommended setup for Claude prompt caching?**

The recommended arrangement for a multi-turn agent combines two mechanisms instead. A breakpoint is a marker telling the prompt cache where a cacheable prefix ends. Set one explicit breakpoint on the static system prefix, the part that doesn't change between turns. Then cover the conversation tail, which grows each turn, with top-level automatic caching. That second half has a condition: it applies only where automatic caching is available, so confirm availability for your platform or setup before relying on it for the tail.